Only a pilot group at a municipal water utility's software unit has Claude Code so far. The developer championing it has enthusiastic anecdotes, but her director wants evidence of who benefits before extending it to the billing and mapping teams.

The Claude Code Analytics API serves both needs. Adoption monitoring identifies which teams and users get the most value from Claude Code, and ROI justification means offering concrete metrics for justifying and expanding its internal use.

She can request each UTC day with `starting_at`, add up every actor's records, and group actors using her own team list. `num_sessions` shows activity, `commits_by_claude_code` and `pull_requests_by_claude_code` show output, and `estimated_cost.amount` (US cents) gives the cost side. Pilot members who signed in with a Claude subscription plan won't appear, since the API tracks only Claude Code usage on the Claude API.